**`YYYYMMDD` and `YYYY-MM-DD` in Infor M3 output**

`YYYYMMDD` and `YYYY-MM-DD` are the two date formats that the Infor M3 ERP returns, according to the Claude for Manufacturing plugin's ERP connector file, `shared/erp-connectors.md`. The same day can appear as `20261015` or as `2026-10-15`, and both forms sometimes occur inside a single record. Shipments carry one date in each format. The plugin's skills are therefore told to read both. Times come as four digits, so `1600` means 16:00.